# State Between Runs: How `ant apply` Remembers What It Did

Automated runs of `ant apply` (`ant` CLI 1.30.0 or later) depend on a handoff. Each run creates or updates Claude API resources from files and writes the outcome to the lockfile, `claude-lock.json`. The next run knows about that work only if it starts from the updated lockfile.

When the handoff breaks, the symptom depends on what the earlier run did. Resources it created get created a second time, and that includes scheduled deployments. If it also updated a resource, the later run refuses to apply instead.

A failed run takes part in the handoff too. An apply that stops partway still records what it managed to create, so the lockfile has to be committed to the default branch regardless of the outcome. GitHub Actions expresses this with `if: always()`:

```yaml
- name: Commit the lockfile
  if: always()
  run: |
    git diff --quiet claude-lock.json && exit 0
    git config user.name "github-actions[bot]"
    git config user.email "github-actions[bot]@users.noreply.github.com"
    git commit -am "Update claude-lock.json [skip ci]"
    git pull --rebase
    git push
```

An unchanged lockfile ends the step at its first line. Otherwise the step commits, rebases in case `main` advanced during the apply, and pushes. It picks up only a lockfile that Git already tracks, so the very first apply belongs on a developer's machine, with the lockfile committed before the workflow is switched on.

Overlapping runs threaten the handoff as well, so only one apply should run at a time. The built-in protection is narrow: it stops a second run only when user, machine and lockfile are all the same. A job-level `concurrency: ant-apply` setting queues the runs, and `ref: main` in the `actions/checkout` step gives each queued run the lockfile commit of its predecessor.